**Why a bare `Bash` ask rule may stop prompting**

A Claude Code user with a `Bash` or `Bash(*)` ask rule may see sandboxed commands run with no prompt, while `git push` still asks under a content-scoped rule such as `Bash(git push *)`. Excluded commands and others that won't run sandboxed keep prompting under the bare rule, and some sandboxed commands can still take the regular permission flow. This pattern appears when sandboxing is on and the sandbox stands in for the whole-tool prompt, which it doesn't do in plan mode or, from v2.1.345, in auto mode. The responsible setting is `sandbox.autoAllowBashIfSandboxed` with the value `true`.